A veterinary practice manager faxes the same labs and suppliers again and again, and she keeps their details on sticky notes around her monitor. She would like a saved set of recipients, sorted into labs and suppliers, and wants to know whether her fax plugin for Claude offers that.

The Fax.Plus plugin, which brings cloud-based fax to Claude, lists six tools on this subject in its Claude marketplace listing. Three concern contacts: `create-contact`, `list-contacts` and `delete-contact`. Three concern contact groups: `create-contact-group`, `list-contact-groups` and `delete-contact-group`.

The names follow one pattern, with a create, a list and a delete tool for contacts and the same three for groups. For her purpose, `create-contact` is the name that matches saving a recipient, and `create-contact-group` matches setting up a labs group. The listing shows names only and does not describe what details a contact holds.